A market researcher keeps survey drafts in two folders for one project and wonders whether both will travel to her new laptop. She uses Claude Desktop on third-party (3P), and her administrator has turned on export.

The export zip includes the files of each project's folder that sits directly inside the **Projects** folder of her Claude files folder, `~/Claude/Projects` by default. If she chose several folders there for one project, only the first is included, so her second folder is left out. The export also takes files that she added under **Files** and the folders there that **Merge into existing** added. In Claude Desktop 20.24353.0 or later, it covers project folders in a `Claude/Projects` folder that the app created inside an allowed folder. Project files are exported from 4.23118.0 onward, and not at all when the administrator sets `allowedOrganizationUuids`.